**Q: I'm new to this. Lots of lessons I use never list a standard code at all. How would the differentiation skill in Claude for Teachers find the standard then?**

With the Learning Commons Knowledge Graph connected, the `k12-lesson-differentiation` skill starts from a keyword search when no code is provided:

```
find_standard_statement(keywords=["<word or phrase>", "<word or phrase>", …], academicSubject="<subject>")
```

The `keywords` parameter is a list of topic words or phrases. A standard matches if ANY of them appears in its description, so it doesn't need to contain them all. The skill has Claude pick the best match from the returned `standards` array. That standard's `code` can then seed a follow-up code search for related standards. Searching its parent prefix, for instance, pulls in the whole family, since code searches return everything beneath the code.